Monitoring thresholds are being set at a podcast show-notes service that serves Claude to audio networks from a Google Cloud project. The engineer planned a single "storage problem" alert with a one-day response window, covering both the bucket and the company's own encryption key.

One window doesn't fit. The service uses Enterprise Frontier Safeguards (EFS, in beta, which Google Cloud calls Preview) on Claude Models on Google Cloud (Google managed), where retained prompts and responses go to its own bucket. The two outages behave differently:

- **Key unavailable:** within about an hour, the affected end customers' requests to any Claude model can be refused, and this lasts until the key works again.
- **Bucket unavailable:** refusals start after a grace period of up to 24 hours and apply only to the models that EFS covers.

The key alert therefore needs a response time well under an hour.